**Telling API failures apart in Ruby**

Ruby code that handles a failed request to the Anthropic API can distinguish failures by class, because the Anthropic Ruby SDK has error classes for HTTP statuses and API error codes. It can also read the API's message, the error code and the details from the error object `e`:

```ruby
e.api_message
e.error_code
e.details
```

Those methods belong to `APIStatusError`. All of this was introduced on 2026-11-04 in version 2.5.0, which also brought error details types and new error type values.